Marisa runs operations software for a regional moving company. She wants an AI agent that sorts incoming quote requests and drafts replies. A colleague recommended the "Claude Code SDK," and she dismissed it because the name suggested a tool only for programming work. Later she noticed that newer articles used a different name and wondered whether these were two separate products.

They are the same product. Anthropic renamed the Claude Code SDK to the Claude Agent SDK, and the new name reflects the SDK's broader capabilities for building AI agents beyond coding tasks. An agent for handling quote requests is that kind of non-coding work. Marisa should look for the Claude Agent SDK. It installs as `@anthropic-ai/claude-agent-sdk` for TypeScript or JavaScript and as `claude-agent-sdk` for Python.